**Editing messages while a compaction streams (Anthropic Go SDK)**

During a compaction scheduled with `CompactBeforeNextTurn()` (beta `compact-2026-09-04`), the streaming tool runner of the Anthropic Go SDK is receiving the summary that will take the place of `Params.Messages`. An append to that slice or a replacement of it in this window makes the stream finish with an error, though the messages you set survive. Changes to other params, such as `runner.Params.MaxTokens = 2048`, remain allowed. To inspect the compaction message, consume all of the turn's events first and then call `runner.LastMessage()`.